**Wasn't prompt caching a finished, stable feature from the day it showed up in the Claude API? That's how I remember it.**

It started as a beta. Prompt caching, which lets you cache prompts and reuse them, became available in the Claude API as a beta feature on August 14, 2024. About four months later, on December 17, 2024, it was among the features that Anthropic made available without a beta header, along with the Models API, the Message Batches API, the token counting API, and PDF support. If you first tried caching after that December date, you would have met it with no beta header needed, which could account for your memory.